**Two questions, two records**

While debugging a translation tool for comic books, a developer needs two answers: did the encryption key setup change last week, and has Anthropic called the key since then? She opens one feed hoping to find both.

For customer-managed encryption keys (CMEK), which let a customer's own key protect the data keys for data stored at Anthropic, the answers are in separate places.

| Question | Where to look |
|---|---|
| Did the CMEK configuration change? | Compliance API Activity Feed |
| Did Anthropic use the key? | The customer's cloud audit log |

Key operations don't appear in the Activity Feed. The cloud's audit log can record every operation Anthropic performs with the key, though on some setups that logging has to be turned on.